**Routes and risk of `UpdateAccountTelemetryDestination` and its Create counterpart**

`UpdateAccountTelemetryDestination` authorizes `POST /v1/organizations/telemetry_destinations/{id}` on Claude Platform on AWS, and `CreateAccountTelemetryDestination` authorizes `POST /v1/organizations/telemetry_destinations`. Each is an account-scoped IAM action that needs `Resource: "*"`, with a workspace ARN having no effect. A telemetry destination is able to export telemetry from all of the organization's workspaces across all regions, so both actions belong only with principals trusted with that full body of telemetry.